A marketing operations lead can clear routine matters herself, but some calls belong to someone more senior. She wants her review tool to tell her which is which and to name the right person.

Part 1 of the `cold-start-interview` skill in Anthropic's product-legal plugin (GitHub repository anthropics/claude-for-legal) has an escalation question for this. It asks who a matter goes to when a review finds a launch risk above policy calibration, a marketing claim that needs scrutiny, a novel issue, or a decision above the user's authority. She can give a name, give a role such as the GC (general counsel), her boss or the head of product counsel, or say "I decide myself." Her answer tells `/launch-review`, `/is-this-a-problem` and `/marketing-claims-review` when to say "you can handle this" versus "loop in [X]."